**When the letter opens with "we'd like to discuss"**

An opening along the lines of "we'd like to discuss", a longer deadline or no hard deadline, and consequence language that is muted or absent together give an infringement letter a soft framing. In send mode, the `/ip-legal:cease-desist` skill in Anthropic's claude-for-legal repository prescribes these features for one setting of the user's enforcement posture. That setting is "conservative", as opposed to "aggressive" or "measured".